**Decision guide: Claude Haiku 5.5 or Claude Haiku 4.5 by token limits**

Two Claude Haiku models are current on the Claude API, and both are Active. Their size limits differ widely, so the size of the workload can settle the choice.

| Model | Alias | Context window | Max output |
|---|---|---|---|
| Claude Haiku 5.5 | `claude-haiku-5-5` | 1M | 128K |
| Claude Haiku 4.5 | `claude-haiku-4-5` | 200K | 64K |

**Does the input exceed 200K tokens?** The context window bounds how much a request can give the model to read. A 450K-token set of logs does not fit Claude Haiku 4.5, while Claude Haiku 5.5 has room for it.

**Could the response exceed 64K tokens?** A 90K-token generated report is beyond the output cap of Claude Haiku 4.5 and within the 128K cap of Claude Haiku 5.5.

**Are both numbers below the smaller limits?** Either model can hold the job, and token limits do not decide the question.

**Is a different family under consideration?** Claude Haiku 4.5 is the only current recommended model with the smaller limits. Every current Fable, Mythos, Opus and Sonnet model matches Claude Haiku 5.5 at 1M context and 128K output.

After choosing, reference the model by its alias, the short ID shown in the table. Claude Haiku 4.5 also has a dated full ID, `claude-haiku-4-5-20251001`. No other current model lists one, Claude Haiku 5.5 included, so `claude-haiku-5-5` is the string to use for the newer model.